**Q: First week with the Java SDK. I expected a new Managed Agents session to start executing at once, but mine begins by waiting. What decides the starting status?**

It depends on whether you supplied initial events at creation. In Claude Managed Agents (beta), a session created without `initial_events` starts in the `idle` status, meaning the agent is waiting for input such as a user message. Nothing is wrong with the session; it simply has nothing to work on yet.

The spelling of the field varies by language. In Java, which you're using, and in PHP it's `initialEvents`. In C# and Go it's `InitialEvents`. Examples written with `initial_events` refer to the same field.